**Code review: alternating `inference_geo` values in the Claude Python SDK**

A pull request adds this helper, described as "split traffic between geos to double throughput."

```python
client = anthropic.Anthropic()

def ask(index, model, prompt):
    geo = "us" if index % 2 == 0 else "global"
    return client.messages.create(
        model=model,
        max_tokens=1024,
        inference_geo=geo,
        messages=[{"role": "user", "content": prompt}],
    )
```

The `inference_geo` parameter picks where model inference runs. Both strings are valid; in fact `"us"` and `"global"` are the only two that the Claude API offers.

**Blocking: the throughput gain doesn't exist.** Rate limits are shared across all geos, so both branches count against the same limits.

**Blocking: half of the calls cost more.** With Claude 4.6 and later models, such as `claude-opus-5-6`, `"us"` is billed at 1.1x the standard rate for input tokens, output tokens, cache writes and cache reads. The `"global"` calls stay at standard pricing. The alternation buys a surcharge with no extra capacity.

**Blocking: `model` is unchecked.** If a caller passes a model earlier than Claude 4.6, the request fails with a 400 error, because those models don't support `inference_geo`. Leave the parameter out for them; they are billed at standard pricing.

**Suggestion:** let the caller choose the geo according to where each request should run. That design carries over if the job later moves to the Batch API, which supports `inference_geo` and lets every request in a batch name its own value.